**Q: I came across something called Logo Generator in the Claude marketplace. What does it actually make, and where does the result end up?**

Logo Generator is a plugin listed in the Claude marketplace, and its listing calls it a "brand mark studio." You supply two inputs, your brand name and your palette. From those it draws a vector symbol together with a wordmark, which is your brand name set as a designed piece of text. The output is saved in your MegaScenes library. The listing has an "Add to Claude" option for adding the plugin.